Midway through building an invoice-reconciliation agent, a developer hears that finance may move model spending to the company's cloud account. She wonders which secret the agent server would present when it calls the model after such a move.

Self-hosted Claude Managed Agents calls that secret the inference credential: the credential that the server holds to authenticate its model calls to your inference provider. It can take different forms, for example:

- a Claude API key
- your cloud provider's credential
- the token that your model gateway accepts

The default provider is the Claude API. Model calls can also go to Amazon Bedrock, Claude Models on Google Cloud (Google managed), Microsoft Foundry, or your own model gateway. For a cloud provider, her server could hold that provider's credential. Her invoice application and the workers don't need the inference credential.